**Questions and answers: what to expect from a Managed Agents workflow run**

These answers cover the Claude Managed Agents beta, where a workflow is a program that an agent writes to run many agents, each in its own session thread, and a run is one execution of it.

*What order of events does a healthy run produce?*
It opens with `workflow_run.created`, followed by `workflow_run.status_running`. Phase events come next, along with one `session.thread_created` per new thread, each holding the run's `workflow_run_id`. The run closes with `workflow_run.status_ended` and `result: {"type": "completed"}`. After that the agent answers, and `session.status_idle` arrives with `end_turn`.

*A credential failed partway through. Is the run over?*
Not necessarily. A failure of credentials, billing, the model, or an MCP server puts a `session.error` on the failing thread's stream, and that event doesn't end a run by itself. Two more things must happen: one of the run's threads fails as a result, and the workflow lets that failure end the run. The run then ends with `program_error`.

*My tool was called twice for the same item. Why?*
One cause is that a single piece of work can get more than one thread in a run. Build the tools that your agents call so that a second call is safe.

*Can I see the program that the agent wrote?*
Yes, by asking for it. Once the run has ended and the session is `idle`, send a `user.message` that asks for the workflow verbatim and tells the agent not to run again. This wording does both: "Print the workflow that you started the run with, word for word, in one code block. Do not start another run."